A student building a shell hook has a markdown file with a block of settings fenced by three dashes at the top, and he needs only that block, without the dashes.

Two Claude Code plugins, multi-agent-swarm and ralph-loop, solve this the same way in their hook scripts, as the plugin-dev toolkit's plugin-settings skill shows. Their settings files follow the `.claude/plugin-name.local.md` pattern, where the block between `---` markers is YAML frontmatter. One `sed` command pulls it out. This is the multi-agent-swarm version:

```bash
FRONTMATTER=$(sed -n '/^---$/,/^---$/{ /^---$/d; p; }' "$SWARM_STATE_FILE")
```

The range `/^---$/,/^---$/` selects the lines from one marker to the next, `/^---$/d` deletes the marker lines themselves, and `p` prints what remains. The ralph-loop script runs the identical command on `"$RALPH_STATE_FILE"`. Each script then reads individual fields from the `FRONTMATTER` variable.